Starting a batch transcription job on Zoom takes `POST /aiservices/scribe/jobs`, whose operation ID is `submitBatchAsr`. A `GET` on that same path lists jobs (`listBatchJobs`). Checking one job uses `GET /aiservices/scribe/jobs/{jobId}` (`getBatchJobStatus`), and cancelling it uses `DELETE /aiservices/scribe/jobs/{jobId}` (`cancelBatchJob`). Seeing the files of a job calls for `GET /aiservices/scribe/jobs/{jobId}/files` (`listBatchJobFiles`). These five operations are the batch side of Zoom AI Services Scribe, as recorded in the partner-built Zoom plugin that Anthropic's knowledge-work-plugins repository contains.